Where does the token come from when a Claude Managed Agents (beta) agent calls a tool on an authenticated MCP server, given that the sandbox holds no such token? It is added in transit. The credential lives in a vault, Anthropic's managed credential store, and it is fetched and attached to the request outside the sandbox. The component doing this is the Anthropic-side proxy through which MCP tool calls are routed.